Right after Claude Desktop updated, requests at Yuki's company began to fail, and her gateway's logs showed it rejecting a value it didn't recognize. She manages a third-party (3P) deployment in which model traffic passes through that gateway.

A likely cause is tool search, which has Claude load connector tools only when it needs them. Claude Desktop v18.57950.1 (2026-12-08) changed tool search to be on by default on most gateways. It comes with a new beta value, and if a gateway refuses that value with an error other than 400 or 422, requests fail. Yuki should check which error code her gateway returns for the refusal. To keep tool search off, she sets `toolSearchEnabled` to `false`.